# Decision guide: choosing a matcher for a Claude Agent SDK hook

In the Claude Agent SDK, a hook entry pairs callbacks with an optional matcher, a pattern that the SDK tests against the event's target. For `PreToolUse`, the event before a tool call, that target is the tool name. Three matcher styles cover three common needs.

| Need | Matcher | What triggers the callback |
|---|---|---|
| A known group of related tools | `Write\|Edit\|NotebookEdit` | The Write, Edit and NotebookEdit tools |
| Tools that share a name prefix | `^mcp__` | Any MCP tool whose name starts with `mcp__` |
| No restriction by tool | Omitted | Tool calls, unfiltered by tool name |

Choose a pipe-separated list when you can name the tools. It is an exact list, and it lets one callback serve all of them, as with the file modification tools in the first row.

Choose a regular expression when the tools follow a naming pattern. The regex `^mcp__` catches MCP tool calls by their prefix, which suits an audit callback.

Leave the matcher out when the callback should run whatever the tool is. In Python the entry is `HookMatcher(hooks=[global_logger])`, and in TypeScript it is `{ hooks: [globalLogger] }`.

The styles are not exclusive, and one event can hold entries of all three scopes. In this Python configuration, each hook name stands in for a callback that you define:

```python
options = ClaudeAgentOptions(
    hooks={
        "PreToolUse": [
            HookMatcher(matcher="Write|Edit|NotebookEdit", hooks=[file_security_hook]),
            HookMatcher(matcher="^mcp__", hooks=[mcp_audit_hook]),
            HookMatcher(hooks=[global_logger]),
        ]
    }
)
```